**`server/discover` and the OAuth Client Credentials extension**

The `server/discover` response is where a Model Context Protocol (MCP) server can advertise that it supports the OAuth Client Credentials extension, which provides machine-to-machine authentication without user interaction. The server lists the extension identifier, with an empty object as its value, under `result.capabilities.extensions`. Advertising is optional but recommended for discoverability.

```jsonc
{
  "jsonrpc": "2.0",
  "id": 1,
  "result": {
    // Other fields...
    "capabilities": {
      "extensions": {
        "io.modelcontextprotocol/oauth-client-credentials": {},
      },
    },
  },
}
```